**The `has no git tag satisfying` install error in Claude Code**

This message appears when Claude Code installs a plugin whose dependency (another plugin it relies on) carries a version constraint, such as `~2.1.0`, that none of the dependency's git tags satisfy. For a dependency named `secrets-vault`, the message contains:

```text
Dependency "secrets-vault@your-marketplace" has no git tag satisfying
```

The error applies to a dependency that has its own repository, and the install fails. A dependency that the marketplace references by a relative path is handled differently: that install uses the marketplace's current copy.